To learn whether a dynamic workflow run finished, failed or was stopped, a Claude Managed Agents (beta) client waits for the run's final status event and switches on one discriminator. The values are `completed`, `error` and `stopped`, and the set can grow. Reading error details before checking the discriminator is a mistake, because completed and stopped runs have no `error` object. A stopped run was stopped by the agent or by archiving the session, and the event does not say which. The discriminator is `result.type`, inside the `result` field of `workflow_run.status_ended`.